**I'm building my first chatbot on the Anthropic API and I'd love for people to go back and forth with Claude, like a real conversation. Who is responsible for keeping track of what's been said so far, me or the API?**

You are. Claude and the Anthropic API keep no messages between requests, so a multi-turn conversation (one with several back-and-forth exchanges in which Claude remembers earlier context) works only when your own application handles the conversation state.

Conversation state here means the running record of what the user said and what Claude answered. Your code stores that record locally, adds each new user message and each Claude reply to it, and sends the complete record with each request. Handled this way, your chatbot feels like a natural conversation instead of a series of isolated questions and answers.